**Can I get our plugin to the whole company without asking every employee to upload it?**

Yes, if your organization is on a Claude Team or Enterprise plan. An Owner can manage the plugin, the folder that packages skills, MCP connectors, commands, and agents, for the organization in one of two ways: make it available to members, or have it installed by default for them. If you built the plugin but aren't an Owner, ask one to do this.

A bundled connector needs its own step. On these plans, an Owner adds the connector for the organization, and each member then connects with their own account.